**What goes in the URL when I revoke a Claude API key?**

I'm new to this. The revoke URL has a placeholder in the middle. Do I paste the secret key there, the one that begins with `sk-ant-`, or maybe the key's name?

**Answer:** Neither. The Claude API's Revoke API Key endpoint takes a single path parameter, `api_key_id`, a string holding the ID of the API key you want to revoke. An ID looks like `apikey_01BcDeFgHjKmNpQrStUvWxYz`, and it is the value in the `id` field of an `APIKey` object. With that ID filled in, the request is:

```
POST /v1/organizations/api_keys/apikey_01BcDeFgHjKmNpQrStUvWxYz/revoke
```

Check the ID carefully first. Revoking turns that key off for good, and there is no undoing it if you picked the wrong one.